A developer running an online furniture shop asks Claude to summarize each product review as data. Her script then digs through the reply with regular expressions to find the fields, and it breaks whenever the wording or layout shifts.

Structured outputs, a stable feature of the Claude API, addresses this directly. She describes the data she wants as a JSON schema, a formal description of the fields and their types, and sends that schema along with the request. Claude's response then follows the schema.

The schema travels with the request, so her code defines the shape of the answer ahead of time. In the Python SDK she can express the shape as a Pydantic class, pass it as `output_format` to `client.messages.parse()` with a supported model such as `claude-opus-5-6`, and drop the regular expressions.